`DISABLE_AUTOUPDATER`, set to `"1"` in the `env` block of Claude Code managed settings, switches off plugin auto-update for all marketplaces, but it has a gap: it doesn't cover plugins with a `command` source. For each such plugin that is enabled, Claude Code runs the command again every session. When the command's output differs from before, Claude Code installs the new output, regardless of the variable.